A lab manager at a biotech company, Dr. Petrov, must report how heavily his researchers use Anthropic's scientific tooling. The number he pulled looks low compared with how often he sees them working with it.

His data comes from the Claude API's Get Token Usage By Dimension endpoint, which is in beta and requires an API key with the `read:analytics` scope or an Admin API key:

```
GET /v1/organizations/analytics/usage?starting_at=2026-06-01T00:00:00Z&group_by[]=product
```

In the response, the `product` value `science` is Claude Science. However, use of the Claude Science plugin in chat and Cowork can be reported under `chat`, `cowork` or `chat_cowork_unified` (Cowork's features inside claude.ai chat) instead. If his researchers mostly use the plugin, part of their activity may sit in those rows, so the `science` row alone can understate it.